**Web search versus web fetch**

*Sometimes users ask about recent news, and sometimes they paste a link to a PDF. Which tool handles what?*

Use the web search tool for the news questions. It looks across the web for information past Claude's knowledge cutoff and cites its sources. Use the web fetch tool for the pasted link, since it retrieves the complete content of specified webpages and PDF documents. Both are Claude API server tools, which run on Anthropic's infrastructure without handler code from you. Here is web search in the Python SDK:

```python
client = anthropic.Anthropic()
response = client.messages.create(
    model="claude-opus-5-6",
    max_tokens=4096,
    tools=[{"type": "web_search_20260209", "name": "web_search"}],
    messages=[{"role": "user", "content": "What is the latest on the Mars rover?"}],
)
```